Zain Lakhani, Chief AI Officer at Pendo, said that at the time of the company's Q&A with Anthropic, all of Pendo's agent tasks used the most capable model. Pendo, which runs its Novus product on Claude Managed Agents, was willing to accept higher token spend in exchange for intelligence. Lakhani said the company would figure out optimization later.